**The `initial_events` field of a Managed Agents deployment**

`initial_events` is an array on a Claude Managed Agents (beta) deployment, the configured instance of an agent in the Claude API. It can hold a user message event, an object whose `type` is `"user.message"` and whose `content` is an array. Here the content is a single text item with an instruction for the agent:

```json
"initial_events": [
  {
    "content": [
      {
        "text": "Compile yesterday's orders into report.md.",
        "type": "text"
      }
    ],
    "type": "user.message"
  }
]
```